**Simpler retries, with no repeated server tool runs**

Two goals shape the recovery when a retry carrying a fallback credit token is rejected by the Claude API. One is to keep trying, by stepping down through simpler forms of the retry. The other is to avoid running server tools a second time while doing so. A recovery routine that tries simpler retries but lets server tools execute twice meets only the first goal. The Claude Platform example that handles both together is called "Recovering from a rejected fallback credit retry".